Setting goals and OKRs (objectives and key results), checking progress, and analyzing or adjusting investments make up one group of tasks. Automating the tracking of outcomes and noticing opportunities along with strategic or investment risks make up another. Both groups are claimed in the Claude marketplace listing for the Dragonboat plugin, which files the first under strategy and steering and the second under outcomes.